**What should a smoke test assert on the response from Anthropic's `/v1/oauth/token`?**

*After each deploy we exchange an AWS STS token to check federation. I was going to parse `expires_in` as a timestamp.*

Treat `expires_in` as a number of seconds. It is not a timestamp. A Claude API Workload Identity Federation exchange at `https://api.anthropic.com/v1/oauth/token` has worked when the response contains two things: an `access_token` that begins with `sk-ant-oat01-`, and that `expires_in` value. Your test can check the prefix and the presence of `expires_in`.

For the failure branch, a rejected exchange can return an opaque `401` `authentication_error` with the message `Authentication failed`. The deny reason for that appears on the authentication history page in the Claude Console.